Apple's and Google's own support articles cover unsubscribing from a Claude Pro, Max, or Ultra plan after the mobile app has been removed from the device. For a plan bought through Claude for iOS, the App Store resource is "If you want to cancel a subscription from Apple" (support.apple.com/en-us/118428). For a plan bought through Claude for Android, the Play Store resource is "Cancel, pause, or change a subscription on Google Play".